Sofia works in procurement at a software company that has already committed spending to Anthropic. The security team has asked for a tool against phishing and impersonation, and she wants to know where to buy it and whether the existing commitment can help pay.

The tool in question is Doppel, a social engineering defense platform powered by Claude. Doppel is available through Claude Marketplace. Customers who are eligible can put a portion of their Anthropic commitment toward the purchase. Two limits matter for Sofia's budget: the option depends on eligibility, and it applies to a portion of the commitment. To learn which route fits, Doppel's Claude Marketplace listing invites buyers to get in touch: "Contact our team to find the right path for your organization." That conversation is Sofia's next step before she counts the commitment toward the cost.